"Industrial remote collaboration" is Scenario 2 in the Unreal Meeting SDK skill of the partner-built Zoom plugin, found in Anthropic's knowledge-work-plugins repository. In it, engineers join a Zoom meeting from an Unreal simulation app. Shared scene context accompanies the live meeting discussion, and Unreal's Blueprint layer drives low-code UI interactions.